# Troubleshooting: healthy latency but a missed rate in an MCP Inspector load test

**Symptom.** An MCP Inspector load test run with `--load-rate` reports good `latencyMs` figures, yet far fewer calls were made than planned, and a warning appears on stderr.

**Cause.** `--load-rate` schedules call starts on an even grid, `1/rate` apart. If every worker is busy when a slot comes up, that slot is dropped and is not made up later, so a burst never follows a stall. A server too slow for the target can therefore show healthy latency while most of the planned load never ran. The Inspector warns when fewer than 90% of the planned starts were started, and `--quiet` drops that warning.

**What to check.**

- `plannedStarts`, `droppedSlots` and `achievedRate`. These three fields are in the summary only when `--load-rate` is set.
- `errorLatencyMs`. The `latencyMs` object describes successful calls alone, so the timing of failed calls is found here. Either object is `null` when it has no calls.
- The target itself. Rates in the high hundreds per second and above are reached only approximately.

**Fix.** Raise `--load-concurrency`, lower the rate, or switch to open loop with `--load-open-loop`.

```bash
mcp-inspector --cli <server> --method tools/call --tool-name search \
  --tool-arg query=mcp --load --load-rate 50 --load-concurrency 20 --load-duration 30
```

**A related reading that is not a fault.** `elapsedMs` can be longer than `--load-duration` by up to one call, because the duration only stops new calls and those in flight are allowed to finish. The server's request timeout, `requestTimeout` in the catalog or config file, still bounds each one. A run that reaches its duration is measured over at least the whole window, which is why `--load-rate 1` for five seconds reports 1 call per second.